**Before falling back to CSV in the Small Business plugin**

Skills in Anthropic's Small Business plugin can fall back to CSV when a CRM is unavailable, but one step has to come before that. The skill first tries a single cheap read against the CRM, and only afterward may it call the system unavailable. An authentication banner alone is not enough grounds for the fallback. The plugin's `crm-of-record.md` states the principle in one line: "An auth banner is not an outage."